Two lessons make up each core topic section of "AI Capabilities and Limitations" on Claude Academy. A learner who reaches Working Memory, for example, first takes the lesson called "Working Memory" and then a second lesson on that same subject. Next Token Prediction, Knowledge and Steerability repeat this pairing. The second lesson of every pair is labeled "Try It Out", followed by the topic name.